# Reading a version number to tell a Claude SDK's license

The license of a Claude API SDK, or of the `ant` command-line tool, follows from the version you have installed. The dividing line is the first release that uses API version `2026-10-21`. That release and later ones are under the Apache License, Version 2.0. Anything older remains under the MIT License.

Some examples of the first Apache 2.0 release:

| Package | Version |
| --- | --- |
| `ant` CLI | 2.0.0 |
| Python `anthropic` | 2.0.0 |
| TypeScript `@anthropic-ai/sdk` | 1.0.0 |
| C# `Anthropic` | 13.0.0 |

Three languages ship more than one package, and they need a closer look.

In TypeScript, each platform package crosses the line in its own 1.0.0 release. Those packages are `@anthropic-ai/bedrock-sdk`, `@anthropic-ai/vertex-sdk`, `@anthropic-ai/foundry-sdk`, `@anthropic-ai/aws-sdk`, and `@anthropic-ai/google-cloud-sdk`.

In C#, two different numbers apply. The main `Anthropic` package switches at 13.0.0. The companions switch at their own 1.0.0: `Anthropic.Bedrock`, `Anthropic.Vertex`, `Anthropic.Foundry`, `Anthropic.Aws`, `Anthropic.GoogleCloud`, and `Anthropic.Mcp`. A project with `Anthropic` 13.0.0 and `Anthropic.Vertex` 1.0.0 has both under Apache 2.0, while v12 of `Anthropic` is still MIT.

In Java, the rule is stated by group: the change covers every `com.anthropic` artifact.

The relicensing asks nothing of your source code. The one follow-up applies if you keep a record of dependency licenses, in which case the entries for the upgraded packages should now read Apache 2.0.